A `type` of `"rbac_group_deleted"` in an HTTP 200 body is what success looks like when an RBAC Group is removed through the Claude API:

```json
{"id": "rbac_group_012rppKaSVsmTo6NqRDXQXNF", "rbac_group_id": "rbac_group_012rppKaSVsmTo6NqRDXQXNF", "type": "rbac_group_deleted"}
```

Here the group's ID appears twice, once under `id` and again under `rbac_group_id`. The body comes from `DELETE /v1/organizations/rbac_groups/{rbac_group_id}`, the beta Delete RBAC Group endpoint, which only Claude Enterprise organizations can call.